**Auto-delete for idle sessions in Claude Desktop on third-party (3P)**

Auto-deletion of idle sessions is a feature of Claude Desktop on third-party (3P), the setup in which model inference goes through a provider that the organization configures. Anthropic announced it in a changelog entry dated Sep 10, 2026, titled "Auto-delete idle sessions in Claude Desktop on third-party (3P)". With it, admins can choose how many days idle sessions stay on people's devices before they are deleted. The entry is filed under the product Claude, the surface Desktop, and the department "IT and admins".